The default effort level in the Claude Messages API depends on the model. Effort, which controls token spending, defaults to `medium` on four models: Claude Opus 5.6, Claude Opus 5.5, Claude Sonnet 5.6 and Claude Haiku 5.5. All other models that support effort default to `high`. Passing a model's default explicitly in `output_config.effort` behaves exactly like leaving the parameter out.